**Q: My LetsBot contact list is a mess, honestly. I assumed Claude could message people through the connector but couldn't help me tidy things up. Am I wrong?**

Tidying up is covered too. The LetsBot connector for Claude has five tools for organizing contacts in LetsBot, the WhatsApp Business management platform. Three act on a contact's status, as their names indicate: `pin_contact` pins a contact, `archive_contact` archives one and `block_contact` blocks one. The other two make assignments: `assign_label` assigns a label and `assign_moderator` assigns a moderator. These sit in the same tool list as the messaging tools, such as `send_text_message`, so the one connector handles both sending and organizing.